**`(N + 1) × R × $X` as a commitment**

`(N + 1) × R × $X` gives the spend to present for an eval hill-climb, the loop that improves a Claude-powered app over several eval rounds. N is the number of planned rounds and the added 1 is the baseline run. R is the number of reps. $X is the cost of one pass at one rep. The N, R and case count shown to the user must match what is then run. If reps or the data split later push the total above the approved ceiling, say so before proceeding.